Why does a tool still execute after a Go program edits the request settings in response to seeing Claude's tool call? In the beta tool runner of the Claude API's Go SDK (`BetaToolRunner`, package `toolrunner`), such an edit shapes only the requests that come later, while the call already made goes ahead. The setting in question is `runner.Params`, and it is no tool for denial. Denying a call takes an approval gate placed inside the tool's handler, ahead of the action.